**Q: We built several skills, and people use them in different Claude products. How does the Analytics API represent skill usage, and is there something separate for each product?**

The Claude organization Analytics API uses `AnalyticsSkillActivity` for per-skill activity data on a given day. It also defines product-specific objects, each holding activity metrics for a single skill on a given day:

- `AnalyticsSkillChatMetrics` holds Claude.ai activity metrics.
- `AnalyticsSkillClaudeCodeMetrics` holds Claude Code activity metrics.
- `AnalyticsSkillCoworkMetrics` holds Cowork activity metrics.

Note that the object with "Chat" in its name is the one for Claude.ai. To see how one skill was used in Claude Code on a particular day, the relevant object is `AnalyticsSkillClaudeCodeMetrics`.